**I've got two terminal windows open. The Claude CLI finds my key in the left one and not in the right one. Shouldn't one export cover the whole machine?**

No. This bash command sets the Developer API key only for the shell session in which you run it:

```bash
export ANTHROPIC_API_KEY="sk-ant-..."
```

The Claude SDK and the CLI read `ANTHROPIC_API_KEY` automatically, but your right-hand window is a different session and never received the value. Running the same line there fixes it for that session. Having the variable present in every new shell takes separate setup, and so does setting it on Windows.